**My Managed Agents workflow run sat paused for a long time and then died with a timeout. Doesn't pausing stop the clock? And can I set the timeout from my code?**

Don't count on a pause stopping it. In Claude Managed Agents dynamic workflows (beta), a workflow run, the agent-started job that spreads work over many threads, has a lifetime of 24 hours by default. A pause might not stop that lifetime from passing, so a run left paused can still expire. A run that outlives its lifetime ends with `result.error.type: "timeout_error"`.

Your client code can't set the lifetime. The agent is able to give a run a shorter one than the default, but that choice belongs to the agent.